**Q: On my office network, which goes through a proxy, the Claude Code VS Code extension throws a dictation error and won't load my cloud sessions. Two separate bugs?**

They can share a cause. In the Claude Code VS Code extension, these three messages fall under one problem when they appear behind a proxy:

```text
Dictation error:
Couldn't load cloud sessions
Cloud sessions could not be loaded
```

They point to dictation or the extension's Cloud tab failing behind a TLS-inspecting proxy, meaning a proxy that inspects encrypted traffic. The first message concerns dictation, and the other two concern loading cloud sessions. That reading applies when you're behind a proxy, so find out whether your office proxy inspects TLS and troubleshoot from there.